**Decision guide: which Windsor.ai for Paid Media command answers the question?**

The Windsor.ai for Paid Media plugin for Claude includes slash commands, which are named with a leading slash. Four of them report on or review ad accounts, and the choice among them depends on the question being asked.

**How are the campaigns performing overall?** Run `/campaign-report`. It produces a campaign performance report across every connected ad account, spanning Google Ads, Meta Ads, TikTok Ads, LinkedIn Ads, Microsoft Ads, Amazon Ads and ChatGPT Ads.

**How does each platform compare with the last period?** Run `/compare-channels`. It organizes results by ad platform and sets this period against the previous one on four measures: spend, conversions, cost per conversion and ROAS (return on ad spend).

**Is spending on track for the month?** Run `/pacing`. It shows month-to-date ad spend against budget for every connected account, client or brand, together with the ones projected to over-spend or under-spend.

**What should be changed?** Run `/optimization-review`. This review of every connected ad account is read-only, and it finishes with a numbered list of proposed changes. According to the plugin's listing, it is safe to run as a scheduled task because it never applies anything.

The four differ in what they put at the center. Campaigns are the subject of `/campaign-report`, platforms and periods are the subject of `/compare-channels`, budgets are the subject of `/pacing`, and proposed changes are the outcome of `/optimization-review`.